`destructiveHint` is a tool annotation, passed to the TypeScript Agent SDK's `tool()` through `extras.annotations`, that says the tool may perform destructive updates. Set it to `true` explicitly on any tool marked `always_ask`. Otherwise the auto mode classifier can approve that tool's calls in place of the `canUseTool` callback. Leaving it unset isn't enough: the MCP specification's default is `true`, but Claude Code treats an unset `destructiveHint` as `false` when it handles `always_ask` calls.

```typescript
// extras argument of tool()
{ annotations: { destructiveHint: true } }
```